A controller at a newly opened plant has no finished jobs on the books yet. He asks how quoting advice can say anything about whether a job will make money.

In Claude for Manufacturing, the `customer-inquiry-intake` skill normally draws actual cost on comparable prior jobs from closed work orders in the ERP (NetSuite or Infor M3). With no cost history, it tells Claude to score the bid/no-bid recommendation on capability and dates alone, and to say that it did. The reasoning runs in two links: without closed work orders there is no comparable job, and without a comparable the commercial half of the judgment is missing. The controller's plant still gets a `bid` or `no_bid`, with the missing cost input named in it.